**Q: Does Anthropic publish anything ready-made that turns a feature idea into a PRD, and how do I call it?**

Yes. The product-management plugin in Anthropic's GitHub repository anthropics/knowledge-work-plugins includes a skill named write-spec. It writes a feature specification or a product requirements document (PRD), starting from a problem statement or a feature idea. The usage form is:

```
/write-spec $ARGUMENTS
```

The skill's argument hint is `<feature or problem statement>`, so what follows the command is the feature or problem you want written up. The plugin is designed primarily for Cowork, Anthropic's agentic desktop application, and it also works in Claude Code.